**Our security team reissues API keys every quarter. Must I delete and recreate each Claude Tag credential?**

No. With the Claude Tag API (beta, Claude Enterprise organizations only), you update the existing credential with `POST /v1/organizations/claude_tag/bundles/{bundle_id}/credentials/{credential_id}`. Put the new secret in `auth`, next to the credential's current `type`, and it overwrites the stored one.

What counts as the secret depends on the type:

- `bearer`: `headers`, listing every header with its value
- `basic`: both `username` and `password`
- `gcp_service_account_key`: `key`
- `oauth2_jwt_bearer`: `private_key`

A body for a `basic` credential looks like this:

```json
{"auth": {"type": "basic", "username": "NEW_API_KEY", "password": ""}}
```

The API can't rotate a credential whose `read_only` field is `true`; that update returns `400` with `credential_read_only`.